**Getting an interface to match its mock**

Building a UI toward a design mock with Claude usually takes two or three rounds, each of which should bring an improvement. In every round Claude implements the change, takes a screenshot, compares it against the mock, and makes adjustments. Two inputs make that possible: the mock itself, and a screenshot tool or browser tool. Claude Academy's AI-native SDLC playbook refers to this as closing the feedback loop with a visual check.